**Q: Came back from lunch expecting my cURL calls to Claude to fail on an expired token. Do I have to log in again every time it lapses?**

Usually not, provided each request fetches the token through the `ant` CLI:

```bash
-H "Authorization: Bearer $(ant auth print-credentials --access-token)"
```

Each run of `ant auth print-credentials` first renews the access token if it has already expired or is about to, so the header gets a renewed token without any action from you. The exception is when the command warns that it couldn't renew the token. In that case, sign in to the Claude API again:

```bash
ant auth login
```